# Retrieving a Managed Agents Session with the Claude API

A Managed Agents `session` is an object in the Claude API that has its own ID. An application that knows this ID can fetch that one session with the Get Session endpoint, which belongs to the beta part of the API:

```
GET /v1/sessions/{session_id}
```

The only path parameter is `session_id`, a string. The endpoint returns a `BetaManagedAgentsSession` object, which is the API's representation of a Managed Agents session.

Three headers are defined for the endpoint, and each one is marked optional:

| Header | Type |
|---|---|
| `anthropic-version` | string |
| `anthropic-beta` | array of AnthropicBeta |
| `anthropic-workspace-id` | string |

A complete curl request to the Claude API uses two of these headers and passes the API key as a bearer token:

```bash
curl https://api.anthropic.com/v1/sessions/$SESSION_ID \
    -H 'anthropic-version: 2026-10-21' \
    -H 'anthropic-beta: managed-agents-2026-04-01' \
    -H "Authorization: Bearer $ANTHROPIC_API_KEY"
```

In the example 200 response, the JSON body carries `"type": "session"` and an `id` of `sesn_011CZkZAtmR3yMPDzynEDxu7`. Its remaining top-level fields can be read in groups:

- **Description and state:** `title`, `status` (for instance `"idle"`) and `metadata`.
- **Timestamps:** `created_at`, `updated_at` and `archived_at`.
- **Configuration:** `agent`, `async_tools`, `budget` and `resources`.
- **IDs of related objects:** `environment_id` (an `env_...` value), `vault_ids` (`vlt_...` values) and `deployment_id`.
- **Results and consumption:** `outcome_evaluations`, `stats` and `usage`.

Some of these fields can be `null`; `archived_at` and `budget` both are in the example session.